**`max_tokens: 1` as a workaround for measuring tool search**

Setting `max_tokens: 1` on a Claude API request turns it into a measurement of input size: the request is sent and the billed input is read from its usage. The technique is needed for tool search, because the token-counting endpoint rejects server tools and so cannot show what tool search saves.

```json
"max_tokens": 1
```

This is a real model call and it is paid for, although the charge is tiny. In the `/claude-api cost-optimize` workflow it requires the same approval as other paid calls.